**Where do a Java client's requests go, and how is that changed?**

With no configuration, requests from the Anthropic Java SDK go to `"https://api.anthropic.com"`. Three settings can point them somewhere else. An environment variable, `ANTHROPIC_BASE_URL`, does it from the process environment. A Java system property, `anthropic.baseUrl`, does the same and wins if the environment variable is also set, which explains why an exported value may appear to have no effect. In code, the option is the `baseUrl()` builder method.